**Is the state report optional in a browser driver?**

*I'm writing a small custom driver on Playwright. I heard you only override what you support, so can I implement navigate and click and nothing else?*

Action members are optional, and ones you don't implement are sent to the API as disabled. The state report is different: every driver for the beta browser toolset needs `_browser_state` in the Anthropic Python SDK, or `browserState` in TypeScript. It returns the open tabs and what changed since the last report.

Anthropic's advanced example driver, `MyBrowser`, is a useful model. It subclasses `BetaAbstractBrowserToolset20260801` and implements the state report together with `navigate`, `screenshot` and `left_click`. The real browser work goes to `backend`, an object you write yourself as a wrapper around a browser automation library such as Playwright.